**Our testers keep telling me that Claude writes "please sign in" in the chat, but there's nothing to click. I thought a button was supposed to show up. Is that a Claude bug or ours?**

It's on your side. When users of a lazy-authentication connector (one that defers OAuth until a protected tool is called) see "please sign in" text in place of a **Connect** button, the MCP server is returning the wrong response. It is sending HTTP `200` with a tool result marked `isError: true`, and Claude passes that text to the model as an ordinary tool failure.

Return a transport-level `401` with a `WWW-Authenticate` header from your HTTP handler, before the request reaches the MCP SDK. That response brings up the inline **Connect** card, unless the organization's Enterprise Managed Auth handles sign-in silently.